**Getting Claude to scaffold an MCP server**

Building your own Model Context Protocol (MCP) server does not have to begin with an empty folder, because Claude Code can generate the scaffold through an official plugin. These steps apply to the terminal:

1. Start Claude Code with `claude`.
2. Enter the install command shown below.
3. Pick **Install for you (user scope)** so that every project of yours has it.
4. Wait for `Plugin is now active.`

```
/plugin install mcp-server-dev@claude-plugins-official
```

The plugin installed by this sequence is `mcp-server-dev`.